**Why Claude Code won't look up a remote path you try to add**

On Windows, contacting a host named in a path can send that host your credentials, and merely looking up the path can trigger the contact. For this reason Claude Code rejects such a location before any lookup when you try to make it a working directory. The rule, in force since v2.1.257, is that Claude Code doesn't add network paths as working directories.